A contract-review tool built on Claude might keep its instructions fixed for months, swap the contract every few hours and receive a fresh question on each call. One breakpoint at the end of the request, which is what a top-level `cache_control` field (automatic caching) provides, does not cache those sections separately. When sections change at different rates, or when the developer wants to choose precisely what is cached, prompt caching in the Messages API offers explicit cache breakpoints: `cache_control` set directly on the content blocks that close each section.